Three scripts are sitting on Kenji's desktop: one checks commits, one runs style checkers and one builds a report. He maintains build tooling and wants to file them sensibly in a Claude Code plugin. The sample `code-quality` plugin in the plugin-structure skill, which belongs to the plugin-dev plugin in anthropics/claude-plugins-official, uses two separate script locations. The hook configuration is `hooks/hooks.json`, and the hook's script lives beneath it in `hooks/scripts/`. A different `scripts/` directory at the top level of the plugin holds the other two scripts:

```
hooks/hooks.json
hooks/scripts/validate-commit.sh
scripts/run-linter.sh
scripts/generate-report.py
```

The top-level `run-linter.sh` is the one that the sample's `lint` command executes. If Kenji mirrors the sample, his commit checker goes in `hooks/scripts/`, and the linter runner and report generator go in the top-level `scripts/`.